**Q: SDL2 setup and teardown for a Zoom Linux video window: where does it go?**

`SDL2VideoRenderer`, the example class in the Zoom plugin's Video SDK Linux guide, puts setup in the constructor and cleanup in the destructor. The constructor calls `SDL_Init(SDL_INIT_VIDEO)`, opens a resizable 1280x720 window, and creates an `SDL_RENDERER_ACCELERATED` renderer. The destructor destroys the texture, the renderer and the window in that order, then calls `SDL_Quit()`.

```cpp
SDL2VideoRenderer() {
    SDL_Init(SDL_INIT_VIDEO);
    window_ = SDL_CreateWindow("Zoom Video", 
                               SDL_WINDOWPOS_CENTERED, SDL_WINDOWPOS_CENTERED,
                               1280, 720, SDL_WINDOW_SHOWN | SDL_WINDOW_RESIZABLE);
    renderer_ = SDL_CreateRenderer(window_, -1, SDL_RENDERER_ACCELERATED);
}

~SDL2VideoRenderer() {
    if (texture_) SDL_DestroyTexture(texture_);
    if (renderer_) SDL_DestroyRenderer(renderer_);
    if (window_) SDL_DestroyWindow(window_);
    SDL_Quit();
}
```

The texture is not made in the constructor, since the class creates it when a frame arrives.